`<parties involved>` is the sample XML header in the prompt that Anthropic's Python example sends to Claude Opus 5.6 to summarize sublease agreements in a consistent structure. The prompt opens with the details to extract, asks for bullet points nested within an XML header per section, and closes with the agreement text. It also instructs Claude to mark anything the document does not explicitly state as "Not specified" and to skip any preamble.

```python
details_to_extract_str = "\n".join(details_to_extract)

prompt = f"""Summarize the following sublease agreement. Focus on these key aspects:

{details_to_extract_str}

Provide the summary in bullet points nested within the XML header for each section. For example:

<parties involved>
- Sublessor: [Name]
// Add more details as needed
</parties involved>

If any information is not explicitly stated in the document, note it as "Not specified". Do not preamble.

Sublease agreement text:
{text}
"""
```